An integration that needs Claude Sonnet 5.5 to skip its initial thinking phase has to stay at `high` effort or lower. Above that, at `xhigh` and `max`, there is no way to disable up-front thinking, and both the thinking and the reply grow much longer. Moving up is justified only when measurements show better quality on the task. The restriction exists because the setting that removes up-front thinking, `thinking: {"type": "between_tools"}`, isn't accepted at those two levels.